**Servers with outdated encryption and Claude Code cloud sessions**

A server that offers only outdated encryption is one possible reason a connection fails from an Anthropic-hosted Claude Code cloud session. The person or team running the server is the one to ask, and the request is that they check the server and bring it up to date. The sign that this may be the cause is a preinstalled tool, `curl` for example, printing `handshake failure`.